Consistency is not only a matter of format. If an application casts Claude as a particular assistant with its own role and personality, consistent output also means that the persona holds from one response to the next. For these role-based applications, the developer has to prompt for that steadiness on purpose. Among the output consistency techniques for Claude Platform, this one is known as keeping Claude in character.